A made-up incident thread, running from a bot alert through investigation, root cause and fix to resolution, serves as sample data in Anthropic's On-Call Kit, a reference kit for putting Claude in a team's incident channel. In the invented story, the cause is "orphaned agents accumulating" and the fix is "reaped; teardown fix." The person, the dates and these details are fictional and describe no real event, which the title signals with the words "FICTIONAL — test fixture". The thread is INC-2035, stored at `test-fixtures/corpus/threads/INC-2035.md` in the anthropics/oncall-kit repository on GitHub.